An IT director is drafting questions for a vendor review, and two sit at the top. What material will the AI draw on, and who sets its limits? For monday, the AI workspace offered in the Claude Marketplace, the listing answers both in one sentence: "It all runs on your own docs, boards, meetings, and data, and you decide what AI can access, sign off on, and spend." So there are four kinds of input, all belonging to the customer, and three things that the customer controls: access, sign-off and spending. The director copies these into his review as monday's stated position, with one row for each of the three controls.